**`claude-sonnet-5` and `claude-haiku-5-5` on the advising side**

`claude-sonnet-5` and `claude-haiku-5-5` share the same reach as advisors in the Claude API's advisor tool (beta). Set as the `model` inside the tool definition, each is valid for five executors, meaning five values of the request's top-level `model`: `claude-haiku-4-5`, `claude-sonnet-4-6`, `claude-sonnet-5`, `claude-haiku-5-5` and `claude-opus-4-6`. Neither can advise `claude-opus-4-7`, `claude-opus-4-8` or any executor outside those five.

```json
{
  "model": "claude-opus-4-6",
  "tools": [{"type": "advisor_20260301", "name": "advisor", "model": "claude-haiku-5-5"}]
}
```